An analyst writing about developer tools notices that one hosting company showed up very early among the add-ons available for Claude, and he wants to know why it did not wait.

The company is Vercel, a platform for building and deploying web applications and agents, and it was one of the first companies to build a skill for Claude's directory. That skill is Deploy to Vercel, shipped for Claude Code and Claude Desktop, and it takes people from prompting to a full production app on Vercel. Andrew Qu, Vercel's Chief of Software, gave two reasons. Vercel has always wanted to shorten the time from idea to production. And people are already doing most of their creative process in Claude, so, in Qu's words, "it makes sense to meet them where they are and let them deploy directly from Claude to Vercel."